"Resolution" is not accepted as the goal of a demand letter. What counts is a concrete ask: a set amount paid by a set date, a named activity stopped, a cure within a given number of days, or particular property returned. Several asks get ranked so that the primary one is distinct from the fallback. This standard for the desired outcome is set by the demand-intake skill in Anthropic's claude-for-legal litigation-legal plugin.